**The payroll run sheet in Anthropic's payroll-prep skill**

Anthropic's Small Business plugin, kept in the anthropics/knowledge-work-plugins GitHub repository, includes a skill called payroll-prep. Its reference file `run_sheet_format.md` defines the run sheet, the document a small business owner looks at before saying yes to a payroll run.

The format starts from how an owner reads. The owner first checks whether anyone's line looks wrong, and then checks whether the business can afford the total. Each item on the sheet has to serve one of those two checks. Anything else counts as clutter, because it makes the owner's skim less careful.

The first check is served by per-person blocks. Every person gets one block with regular, overtime and PTO (paid time off) lines and a gross figure. A flag, meaning a note about a problem in that person's data, sits inside the block. The format rejects a separate flag section at the bottom of the sheet on the grounds that flags placed there get skipped. The reference gives this sample:

```
Marcus Reyes
  Regular      32.0 h @ USD 34.00      USD 1,088.00
  Overtime      0.0 h
  PTO           8.0 h               $  272.00
  Gross                             USD 1,360.00
  FLAG  Thursday 3/12 — clocked in 6:40 AM, no clock-out. Hours unknown.
        Gross above excludes that shift.
```

The last line of the sample follows a specific rule. When a shift has unknown hours, the skill instructs Claude to say what the gross excludes. Without that note, USD 1,360.00 would read as a final number, and the owner would approve an incomplete check.